**Q: What's the difference between `getItems()` and `pagingEachItem()` on Claude API list results in PHP? I'm filling a dropdown with all available models and don't know which to pick.**

Pick `pagingEachItem()`. A list call in the Claude API PHP SDK returns a page, which may hold only part of the full list. `getItems()` gives you the items on that current page only, while `pagingEachItem()` fetches every item.

```php
$ids = [];
foreach ($client->models->list()->pagingEachItem() as $model) {
    $ids[] = $model->id;
}
```

Avoid looping over the page object directly. A `foreach` over a page yields pages, not items, so the loop variable wouldn't be a model. Use `getItems()` when the current page is all you need.